How much code must be rewritten to preserve the latest turns in an existing Claude API compaction loop? Very little. The check on `stop_reason` stays, the way a conversation continues from its summary stays, and each request sent once the history has been replaced stays. The developer edits the choice of messages sent for summarizing and the content placed after the returned block. Those two edits turn the ordinary on-demand loop into keep-tail compaction, a beta feature that keeps recent turns word for word.